Before the self-hosted Claude Managed Agents server is installed on Kubernetes, it needs a PostgreSQL login and a database owned by that login. An administrator sets them up in three statements: create the role, grant it to the current user, and create the database. The password that fills the `...` comes from `openssl rand -hex 32`. Role and database share one name, `cma_server`, spelled with an underscore:

```sql
CREATE ROLE cma_server LOGIN PASSWORD '...';
GRANT cma_server TO CURRENT_USER;
CREATE DATABASE cma_server OWNER cma_server;
```